**Finding out what took effect after a Workspace conflict in the Claude API**

A request to the Claude API's beta Workspaces endpoints can have one setting left as it is because a different request changed the same Workspace. To learn which of its remaining changes are in place, the caller checks the `message` of the error. Recovery has two steps when the change is still wanted: read the Workspace first, then resend the request. This guidance belongs to the 409 error with the following code:

```
error_code: "workspace_changed_concurrently"
```